**Q: Claude just made me a nice little diagram and I'd love to send my team a link. Someone said the Railway connector can put that kind of thing online. Did I hear right?**

You did. According to the Railway connector's listing in the Claude marketplace, Claude can publish self-contained artifacts to a public URL in seconds, and it does so via Railway Functions. The listing gives three examples of such artifacts: a static page, a React component, and a diagram. Your diagram fits that description, provided that it is self-contained. Keep in mind that the resulting URL is a public one. Among the connector's tools is one named `deploy-artifact`.